A research director tells the IT lead, in plain terms, that the Claude for Office add-in must not run on files marked with the company's top label. The lead needs to turn that sentence into configuration.

The access-policies command in the claude-for-msft-365-install plugin calls this the common ask. It is met by one `access_policies` statement that denies `addin.access`, the kill switch for whether the add-in runs at all on the open document. The resource has type `open_file` and matches the Microsoft Purview sensitivity label by its GUID, which stays stable across renames and locales. The `description` is optional and helps attribute the block in UI copy and telemetry:

```json
{
  "effect": "deny",
  "action": "addin.access",
  "resource": {
    "type": "open_file",
    "identifiers": [{ "type": "mip_label_guid", "equals": "<guid>" }],
    "description": "Highly Confidential"
  }
}
```